**Some of our earliest Linked billing customers approved just `org:billing_attribution`. I assumed that every linked customer has a personal token I can bill with. True for them too?**

Not for them. In Claude Platform Linked billing (beta), where customers pay for your product's Claude usage through their own Claude organization, approving only the deprecated scope `org:billing_attribution` gives the customer no token of their own.

That leaves one way to bill these customers: your back end authenticates as the app's operator service account, which is the service account selected on the app's **Client authentication** tab in the Claude Console. If you would rather use customer tokens, each of those customers has to approve again with the scopes `billing:attribution offline_access`, after the app has both scopes turned on and has a default workspace.